**Q: `ant` has a `--beta` flag. When am I actually supposed to use it?**

Rarely. In the `ant` CLI for the Claude API, resources that are in beta, including agents, sessions, deployments and environments, sit under the `beta:` prefix. Any command in that namespace sends the right `anthropic-beta` header for its resource automatically, so these work with nothing extra:

```bash
ant beta:agents retrieve --agent-id agent_01...
ant beta:sessions:events list --session-id session_01...
```

The `--beta <header>` flag exists to override the header that the CLI would send by default. Opting into a different schema version is an example of a reason to do that. If the default suits you, write the `beta:` prefix and leave the flag off.